# Worked example: sizing and saving one 1280×720 I420 frame

Raw video from the Zoom Meeting SDK for Windows arrives as a `YUVRawDataI420` object in YUV420 format, also called I420. Such a frame is made of three planes. The zoom-meeting-sdk-windows skill in the partner-built Zoom plugin labels them Y for brightness, U for blue-difference and V for red-difference, and reads them with `GetYBuffer()`, `GetUBuffer()` and `GetVBuffer()`. The dimensions come from `GetStreamWidth()` and `GetStreamHeight()`.

Suppose those two calls return 1280 and 720. The skill's sizing rules give these results:

- **Y plane.** It is full resolution, so it holds width × height bytes: 1280 × 720 = 921,600.
- **U plane.** It is a quarter of the Y plane, (width/2) × (height/2): 640 × 360 = 230,400.
- **V plane.** It matches U at 230,400 bytes.
- **Whole frame.** The three planes add up to 1,382,400 bytes, which is width × height × 1.5.

The skill's example writes each frame to the end of a binary file named `output.yuv`, with Y first, U second and V last:

```cpp
int width = data->GetStreamWidth();
int height = data->GetStreamHeight();
size_t ySize = width * height;
size_t uvSize = ySize / 4;

std::ofstream outputFile("output.yuv", std::ios::binary | std::ios::app);
outputFile.write(data->GetYBuffer(), ySize);
outputFile.write(data->GetUBuffer(), uvSize);
outputFile.write(data->GetVBuffer(), uvSize);
outputFile.close();
```

Here `data` is the `YUVRawDataI420*` handed to the frame callback. For playback, the skill gives an `ffplay` command that names the raw format, the pixel format and the frame size:

```
ffplay -f rawvideo -pixel_format yuv420p -video_size 1280x720 output.yuv
```